# Worked Example: Checking the MCP Governance Working Group's Six-Month Criteria

A contributor wants to judge whether the Model Context Protocol (MCP) Governance Working Group (WG) has met its first set of success criteria. The figures below are hypothetical, while the thresholds come from the group's charter.

**Fix the horizon first.** Horizons are counted from the charter approval date recorded in the charter's Changelog. The stated dates, 2027 Q2 for six months and 2027 Q4 for twelve months, assume approval in November 2026.

**Then test each of the five six-month criteria.**

- *Decision recording.* The decision-recording convention must be adopted and applied to at least 3 recorded meetings. If it was adopted but used in only 2, the criterion is not met.
- *Values doc.* The doc must have landed in `docs/community/`, and the draft must have received at least 3 substantive community comments beforehand. Four such comments on the draft followed by publication passes. Comments that arrive only after landing do not satisfy the condition.
- *Meeting notes.* The GitHub Discussions category "Meeting Notes - Governance WG" must be live, with notes from every monthly working session held. Five sessions held and four sets of notes posted falls short.
- *Lead diversity.* The org-diversity invariant allows no more than 2 Leads from any single organisation, and it must hold throughout the term. A third Lead from one organisation, even for a few weeks, breaks it.
- *Leadership meeting.* The Lead must have attended the monthly Core Maintainer plus WG/IG leads meeting, where IG means Interest Group, at least 4 times. Exactly 4 attendances passes.